**How do I see activity for chat projects across my organization from Python?**

Use the organization analytics resource in the Anthropic Python SDK. The method sits several levels deep, under `apps`, then `chat`, then `projects`:

```python
projects = client.organization.analytics.apps.chat.projects.list()
```

That call sends GET /v1/organizations/analytics/apps/chat/projects. Its signature is `list(**params)`, and its return type is `SyncPageCursor[AnalyticsProjectActivity]`, a cursor-paginated list whose items are `AnalyticsProjectActivity` objects. The accessor mirrors the URL segment for segment after `analytics`, so the full `apps.chat.projects` chain is needed. Other analytics resources in the same SDK, such as connectors and skills, hang directly off `client.organization.analytics` without the `apps.chat` part.